A customer handed Greta an envelope of cash covering half the bill for a catering job. The invoice in GoHighLevel still shows the whole amount as unpaid, because the money never went through it.

For cases like this, the Invoices & Payments for GoHighLevel plugin, a MakeBox plugin for Claude, includes the record-payment skill. It notes on a GoHighLevel invoice that the customer already paid outside of it, either fully or in part. Its description says to use it when someone says they were paid in cash, by check, by bank transfer or on another terminal. Greta's half payment fits the partial case: she can tell Claude that the customer paid her half in cash, and record-payment notes that payment on the invoice in GoHighLevel. A full payment by bank transfer would be noted the same way.